A fleet-dispatch service written in Go lists Claude models at startup and sets a `Betas` field so that the request carries a beta header. On upgrading to the Go SDK for Claude API version `2026-10-21`, the engineer finds that the struct has no such field.

`ModelGetParams` and `ModelListParams` both lose `Betas`. A Models request with beta headers now goes through `client.Beta.Models`, and the list call takes `anthropic.BetaModelListParams`:

```go
// Before
page, err := client.Models.List(ctx, anthropic.ModelListParams{
	Betas: []anthropic.AnthropicBeta{beta},
})

// After
page, err := client.Beta.Models.List(ctx, anthropic.BetaModelListParams{
	Betas: []anthropic.AnthropicBeta{beta},
})
```

Two things change in the call: the service path and the params type. The slice of `anthropic.AnthropicBeta` values stays as it was. The beta methods return `BetaModelInfo`, where `client.Models` returns `ModelInfo`.